School pickup is in ten minutes, and the developer of a stargazing planner built on Claude wants the next eval pass to finish while he is out. Nobody will be watching if the requests start failing or crawling.

The eval hill-climbing workflow (change the app, re-run a fixed eval, repeat) has a gate for this, called a canary. Ahead of any unattended or expensive pass, he runs a single case and compares its errors and its latency with the profile of the baseline, the original run before any changes. A case that looks like the baseline clears the full pass to start. A degraded one, with new errors or much slower responses, means he holds the round instead of spending every case on it. The check costs one case and fits into his ten minutes.